In a config file for an apartment listing writer, a developer has jotted plain numbers: start trimming at 30000, retain 3, remove at least 5000, spare the web search. Now those notes have to become a Claude API request that drops old lookups from long sessions.

The matching feature is tool result clearing (`clear_tool_uses_20250919`), part of the context editing beta. Its numeric options are not bare numbers. `trigger`, `keep` and `clear_at_least` are each an object with a `type` naming the unit and a `value` giving the amount. `exclude_tools` has a different shape: a plain list of tool names. As a Python dictionary:

```python
edit = {
    "type": "clear_tool_uses_20250919",
    "trigger": {"type": "input_tokens", "value": 30000},
    "keep": {"type": "tool_uses", "value": 3},
    "clear_at_least": {"type": "input_tokens", "value": 5000},
    "exclude_tools": ["web_search"],
}
```

He passes it as `context_management={"edits": [edit]}` to `client.beta.messages.create(...)`, together with `betas=["context-management-2025-06-27"]`.